**Anatomy of a request: the headers on an OAuth call to the Messages endpoint**

This curl call reaches the Claude API with the OAuth token from an `ant` CLI login instead of an API key:

```sh
curl https://api.anthropic.com/v1/messages \
  -H "Authorization: Bearer $(ant auth print-credentials --access-token)" \
  -H "anthropic-version: 2026-10-21" \
  -H "content-type: application/json" \
  -d '{"model": "claude-opus-5-6", "max_tokens": 1024, "messages": [{"role": "user", "content": "Name three rivers."}]}'
```

**`Authorization: Bearer`** is where an OAuth token travels. An API key uses `x-api-key:`, so a curl or httpx script being converted needs a different header name and format. Placing the token where the key used to sit is not enough.

**`--access-token`** makes `ant auth print-credentials` emit the bare token. If the flag is dropped, the command prints the full credentials JSON, and the shell inserts all of it after `Bearer`. The symptom doesn't point clearly at the cause: the response comes back empty, or curl reports an HTTP/2 protocol error.

**`anthropic-version: 2026-10-21`** and **`content-type: application/json`** accompany the token in the documented call.

**`anthropic-beta`** is absent here, as it is from the documented example, which sends no OAuth beta header. It is still worth knowing. The Python and TypeScript SDKs attach `anthropic-beta: oauth-2025-04-20` by themselves whenever they authenticate with an OAuth or federation token. A hand-written request gets no such help, so if one answers 401, try adding that header as another `-H` line.